**A colleague told me every number in the S&P Global earnings preview can be clicked to see where it came from. Really every one?**

Your colleague is right about what the skill requires. The `earnings-preview-single` skill mandates an appendix table documenting every claim in the report, numeric and non-numeric, with the columns Ref #, Fact, Value and Source & Derivation. Each number in the report body must be a clickable `<a href="#ref-N">` link that scrolls to an appendix row carrying `id="ref-N"`, with IDs running `ref-1`, `ref-2` and so on. A number without its link makes the report incomplete. Value holds the exact figure as displayed, and for non-numeric facts it is left blank or reads "N/A".